An origin, a heading, the text itself and a type marker make up the minimum that the Claude API needs for one piece of citable content. They map to the string `source`, the string `title`, the array `content` and the string `type`, which must equal `"search_result"`. Two objects can be added but are not required: `citations`, which is off unless enabled, and `cache_control`, such as `{"type": "ephemeral"}`. The smallest valid `search_result` block is:

```json
{
  "type": "search_result",
  "source": "kb://article-1234",
  "title": "Article Title",
  "content": [{"type": "text", "text": "Article body text."}]
}
```